A travel app has a Java helper that configures every live Claude call with `speed` and `fallbacks`. A developer is now building an offline job that writes thousands of destination guides, and copies the helper's settings across, trusting autocomplete to show what is allowed.

Autocomplete is an unreliable guide here. On the Message Batches API, which runs Messages API requests asynchronously, a request can't set `stream`, `speed`, `fallbacks` or `max_tokens: 0`. This holds even where the Java SDK builder has a method for the setting.

The guide job should leave those settings out and use a nonzero token limit:

```java
BatchCreateParams.Request.Params params = BatchCreateParams.Request.Params.builder()
    .model("claude-opus-5-6")
    .maxTokens(16000L)
    .addUserMessage("Write a weekend guide to Lisbon")
    .build();
```

The live helper and the batch job need separate configuration code.